A developer maintaining a plant's quoting workflow is thinking ahead. Saved bid records may one day be in an earlier layout than the quoting step expects, and she wants to know how they will be read.

In Anthropic's claude-for-manufacturing plugin, the supplier-bid contract requires both of its records, the supplier bid and the selection record, to carry an integer stating which layout they follow. The contract is at version 1:

```yaml
contract_version: 1
```

When a record's `contract_version` is older, the `quote-build` skill reads the fields it knows and treats the rest as absent. The contract attributes this behavior to the contracts README, which holds the rules governing every contract in the plugin. Elsewhere in the same contract, citing `absent-is-not-zero.md`, an unsupplied field is never turned into zero or a default.